**How a question becomes an answer when Claude needs a function**

Suppose a user asks an application built on Claude, running through Google Cloud's Vertex AI, for the exact time. The application first sends that message along with a tool schema describing a time function. Back comes an assistant message with multiple blocks, text plus tool use. The application pulls out the tool call information and runs the function. It then returns the result to Claude together with the complete message history, and finally gets Claude's final response. Those five steps are the pattern for tool use with Claude.